Mateo fixed failing shell commands on his team's Ubuntu 26.04 workstations on Friday. After weekend reboots, Claude's commands in Claude Desktop Code sessions were failing again, although nobody had removed any packages.

AppArmor is the likely explanation. On Ubuntu 24.04 and later, it can block the Code session sandbox even when `bubblewrap` and `socat` are both installed, and shell commands then either fail or run unsandboxed.

The remedy behaves differently by release. On Ubuntu 24.04, adding an AppArmor profile for bubblewrap allows the sandbox. On Ubuntu 26.04, an administrator who adds that profile can lose it: Ubuntu's own AppArmor profile for bubblewrap can replace it after any reboot or AppArmor reload, and shell commands then fail again. Mateo had applied the 24.04 fix, so on his 26.04 machines he can't rely on the added profile surviving a restart.